An architect at a tutoring company is choosing a way to host agent sessions, and he doesn't want one session's agent to hold a credential that reaches other sessions' work.

The self-hosted sandbox demos in anthropics/claude-quickstarts, under `managed-agents/self-hosted-sandboxes/`, differ on exactly this point. The credential at stake is the environment key, which can claim any session's work in a self-hosted environment.

`cloudflare-containers/` passes that key into every container, where the agent can read it through bash, so it is the wrong fit here. `cloudflare-worker/` keeps the environment key out of anything the agent can read. `modal/`, `daytona/`, `vercel/` and `docker-memory/` take another route and give each sandbox a per-session token instead of the environment key. Any of those five meets his requirement.